For a business selling access to events, a runnable example shows customers a venue map and all-in fee disclosures, and supports transfers, waitlists, and timed holds. Operators get price moves that preserve fees, releases of holds that add real capacity, and event pacing in their portal. These features make up the entertainment vertical of the open-source Claude for commerce blueprint.